Half an hour saved per judge each day, repeated across more than 4,000 courtrooms, would amount to hundreds of additional judges for India without any new hires. That estimate belongs to Utkarsh Saxena, the CEO of Adalat AI, a nonprofit building technology for courts. He offered it in Anthropic's case study, which notes that India has only about 20 judges per million people.